**Q: Pulling a call list from Zoho CRM for a Small Business plugin skill. Am I right that the default already excludes converted leads?**

Yes. In Anthropic's Small Business plugin, the shared CRM-of-record reference tells skills to pass `converted=false` when pulling a working lead list from Zoho CRM, and it notes that this value is the default. A converted lead is one that Zoho has already turned into a Contact, an Account and a Deal. If those leads get into the pull, a closed-won customer reappears on the list as someone to call. The reference gives a comparable rule for Salesforce, where the `Lead` object is read with `IsConverted = false` because a converted lead's row persists and must be excluded.